In a Java app that suggests knitting patterns, a logging helper prints "unknown host" whenever a request has no server address. The branch was added because handmade requests in the tests sometimes lacked one. A new maintainer wonders whether it can be deleted.

It can, once the project is on the Claude API Java SDK release for API version `2026-10-21`. In v2, an `HttpRequest` could be built without a base URL, and its `baseUrl()` then returned `null`. In the newer release `baseUrl()` still returns a `String`, and that string is never `null`. Requests built by the SDK itself already had a base URL, even in v2.

The handmade test requests do need fixing, since `build()` now throws `IllegalStateException` without a base URL:

```java
HttpRequest request = HttpRequest.builder()
    .method(HttpMethod.GET)
    .baseUrl("https://api.anthropic.com")
    .build();
```